The maker of a plant care chatbot asked the Claude API to reuse her prompt between calls. Every request succeeds, no warning appears, and the bill hasn't moved.

With prompt caching, a prompt below the model's minimum cacheable length (512 tokens on Claude Opus 5.6) is processed without caching even when it is marked with `cache_control`, and the API returns no error. The response's usage fields reveal what happened. This Python example prints them:

```python
client = anthropic.Anthropic()

response = client.messages.create(
    model="claude-opus-5-6",
    max_tokens=1024,
    cache_control={"type": "ephemeral"},
    system="You give short plant care advice.",
    messages=[{"role": "user", "content": "Why are my fern's leaves brown?"}],
)
print(response.usage.model_dump_json())
```

If `cache_creation_input_tokens` (tokens written to the cache) and `cache_read_input_tokens` (tokens retrieved from it) are both 0, the prompt wasn't cached. The likely cause is that it is too short, as this one-line system prompt is.